An infrastructure engineer is wiring the Claude Managed Agents (CMA) dispatcher into an existing cluster. He has to open the right port, mount a certificate in the right place, and feed a log pipeline that parses structured lines only.

`cma-dispatcher`, which hands CMA work items to sandbox pods, listens over HTTPS on the address in `-listen`, by default `:8443`. Its serving certificate comes from `-tls-cert-file` and `-tls-key-file`, which default to `/etc/cma-dispatcher/tls/tls.crt` and `/etc/cma-dispatcher/tls/tls.key`. Mounting the pair at those paths needs no flags.

Logging is set by `-log-format`, which accepts `text` (the default) or `json`. For his pipeline he picks `json`:

```sh
cma-dispatcher -log-format json
```

The variables `CMA_DISPATCHER_LISTEN` and `CMA_DISPATCHER_LOG_FORMAT` supply the defaults of the matching flags.